Someone who has finished setting up an organization in the Claude Console and asks "how do I start using the Claude API now?" still has a billing step ahead. The organization has been created, but its account has not yet been funded. What is missing is usage credits: they must be purchased and added to the organization's balance, and only then can the Claude API be put to use.